Jonas wrote a small script that fires when Claude finishes a turn and pings him if background shell work is still going. It looked for entries labeled `shell`. After he updated Claude Code, it stopped noticing the script that watches his test logs.

His script is a Stop hook, and the log watcher is a Monitor's script. Stop and SubagentStop hooks get a `background_tasks` list. Claude Code 2.1.329 (November 19, 2026) changed both hooks to list a Monitor's script as `monitor`, not `shell`, in `background_tasks`.

To count the watcher again, Jonas updates his hook to match `monitor` as well as `shell`. Any SubagentStop hook of his that filters `background_tasks` on `shell` needs the same edit. If he would prefer to ignore Monitors and hear only about shells, the separate label lets him leave `monitor` out.